**`invalid_scope` on a Linked billing pushed authorization request**

`invalid_scope` is an error that `auth.claude.com` returns when it refuses a pushed authorization request from a Linked billing app (Claude Platform OAuth, beta). One cause is a request that asks for a scope the app doesn't have. Another is timing: a request sent in the few minutes after the app's scopes change, before the change reaches `auth.claude.com`, is also refused. In the timing case, wait and send the request again.